Dev's first desktop driver could only take screenshots and click, and it never paused for permission. After he added typing so that `claude-sonnet-5-6` could fill in a search box, the same setup line would no longer construct the object.

Both observations follow from one option of the beta computer toolset (`computer_toolset_20260801`) in the Anthropic Python SDK. The `confirm` option takes a callback that is asked before each call runs and approves it by returning `True`. The constructor requires that callback while `type`, `key` or `hold_key` is enabled, so Dev must now supply one to his `BetaAbstractComputerToolset20260801` subclass:

```py
desktop = MyDesktop(backend, confirm=confirm)
```

His earlier version ran silently because, with no `confirm`, nothing is asked before any call, clicks included. Even then key presses were possible, since the `text` of a click, scroll or drag reaches the driver.